**Q: Blurry phone photo, tolerance illegible. Does claude-for-manufacturing fill in a typical value?**

It is not permitted to. Under the plugin's intake form contract, each entry in a line item's `specs` has a `reading_basis` that records how the value was read. A callout that is present but not legible gets `unreadable_flagged`. Its `nominal` and `tolerance` stay null, and the line goes for human review.

The other three values are `printed_callout`, `general_note` and `from_text`, and each describes something actually stated on the drawing or in the customer's text. No value exists for a tolerance worked out from the feature type or from what is typical. The contract leaves one out because `customer-inquiry-intake`, the skill that emits the form, is not allowed to derive a tolerance that way at all.